Claude Platform's general guide to effort levels links each level of token spending to a kind of task:

- `low`: simpler tasks, such as subagents, that need the best speed and the lowest cost.
- `medium`: agentic tasks that balance speed, cost and performance.
- `high`: complex reasoning, difficult coding problems and agentic tasks.

This mapping is only a general guide. Where the recommended effort levels for a specific Claude model differ from it, the model's own recommendations should be followed.